# Troubleshooting smart reports in Claude Enterprise

Smart reports are analyses of how a team on a Claude Enterprise plan uses Claude. These entries explain common surprises.

**You can't create a new report.** The organization may have reached its limit of 10 reports per month at no charge. Count queued and in-progress reports along with completed ones, since they also count toward the limit. Failed reports are excluded from the count. The limit resets on the first day of the next calendar month, and the smart reports page displays that date. If you need more reports sooner, contact your account team.

**The organization is on Claude Enterprise but can't use smart reports at all.** Check how the organization is configured. Customer-managed encryption keys (CMEK), a HIPAA configuration, or a hybrid deployment with inference running on the organization's own cloud provider each make smart reports unavailable.

**Claude Code activity is missing.** When an organization uses zero data retention for Claude Code, its smart reports omit Claude Code and cover chat and Claude Cowork.

**Some sessions have no summary.** This is expected for sessions that Claude identifies as involving restricted topics, a group that includes personal conversations. Such sessions feed only the aggregate analysis, and no summary is included for them.

**Personal conversations show no individual sessions or names.** Smart reports go one step further for personal conversations than for other restricted topics: besides having no summaries, they include neither individual sessions nor names.